**Q: `/recap` works when I type it in Claude Code but gets declined from my routine. Bug?**

That's intended. Claude Code 2.1.284 (September 28, 2026) changed `/recap` to decline with a short notice when the command arrives relayed from a chat thread, or from a routine or webhook. The chat-thread rule included your own thread, so being the author of the message doesn't get it through. The release left these entry points running `/recap` as before:

- the terminal
- the Claude apps
- Remote Control
- `-p`
- an SDK host

To get your recap, issue `/recap` from one of those places instead of the routine.